**Q: Audio is coming through fine in the Zoom RTMS SDK, but the metadata in `onAudioData` never says who is talking. How do I get the speaker?**

That happens when you use AUDIO_MIXED_STREAM, the mode that combines all audio, so the metadata carries no speaker userId. The RTMS troubleshooting guide in the partner-built Zoom plugin (Anthropic's knowledge-work-plugins repository) offers two fixes. The first identifies the speaker through `onActiveSpeakerEvent`:

```javascript
client.onActiveSpeakerEvent((timestamp, userId, userName) => {
  console.log(`Current speaker: ${userName}`);
});
```

The second switches to AUDIO_MULTI_STREAMS, which delivers per-participant streams:

```javascript
client.setAudioParams({
  dataOpt: 2  // Per-participant streams
});
```